**Q: Where do the findings from a TestDino audit of my Playwright tests get written down? Somewhere I can open them?**

They go into a local markdown file. In the TestDino plugin's `testdino-audit` skill, this step comes after the audit context has been fetched from the TestDino MCP server. The skill tells Claude to review the local Playwright target, meaning the test code being audited, using the context that the server returned, and to write its findings to a local markdown file. `TEST-AUDIT.md` is the name the skill gives as an example rather than a required one. Submitting the completed report to TestDino is a separate step that follows.